An IT director at a regional insurer has a week to recommend whether to adopt a newly released model, and public leaderboard gaps look too small to settle it. He needs a short plan for testing.

Anthropic's article "How to evaluate new models: four best practices from six teams" ends with a four-point checklist, drawn from Optiver, Rogo, Deloitte, Walleye Capital, Factory and Box:

- Start from the inputs and standards of the real work.
- Sweep every effort level, set a default, and revisit with each new model.
- Score more than the task pass rate, including latency, cost, and variance.
- Retire tasks and build harder ones as your eval nears saturation.

Effort controls how much a model reasons, checks and explores before answering. The article lists these four because they kept showing up across the six teams.